**Script critique: a bootstrap job that must not run twice**

An operator wrapped the agent identity setup for self-hosted Claude Managed Agents in a script and scheduled it for every deployment of a Docker Compose stack. Agent identity is the feature in which the server signs tokens that name its agents.

```bash
mkdir -m 700 agent-identity
openssl genpkey -algorithm RSA -pkeyopt rsa_keygen_bits:2048 -out agent-identity/signing-key.pem
CMA_AGENT_IDENTITY__ISSUER=https://agents.example.com \
CMA_AGENT_IDENTITY__KEY_FILE=./agent-identity/signing-key.pem \
  ./cma-server export-issuer -out issuer-files
mv agent-identity compose/agent-identity
```

*What is right.* The commands are correct when run from the top of the extracted archive. The export writes the public keys into `issuer-files/.well-known/`, and the `mv` fits an archive that has a `compose` directory.

*The schedule is wrong.* A second run of the key and export commands can overwrite the key and publish a different one. Receivers, the MCP servers or gateways that verify tokens, then refuse what your servers send. Take these commands out of the recurring job.

*Ownership is missing.* From the directory that contains `agent-identity`, run `sudo chown -R root:root agent-identity`. Leave it out only on Docker Desktop on macOS or with rootless Docker.

*The mount is missing.* In `docker-compose.yml`, remove the `volumes: *server_mounts` line from the `cma-server` service and uncomment the `volumes:` block beneath it. That service then stops reading `x-server-mounts`, so copy any earlier edits of that list into the block.

*Hosting is missing.* Someone has to serve `issuer-files` at the root of the issuer's hostname with the content type `application/json`. A static web host is enough. The Managed Agents server's own address will not do, because the keys are not served there at the paths receivers fetch. Keep the issuer an `https://` URL free of a path or trailing slash, on a hostname you can hold on to.